**Our dashboard flags any request where `high` effort thinks less than the typical `medium` request. Is that really an anomaly?**

No, that overlap showed up in Anthropic's own measurements. Across three runs of one prompt on Claude Opus 5.5, `high` effort spent between 19 and 116 thinking tokens, with 450–578 output tokens. The `medium` runs spent 77–97 thinking tokens. One `high` run therefore used less thinking than any `medium` run.

Effort sets how many tokens Claude spends on a response, yet individual runs vary, so a single request says little about its level. Have the dashboard compare averages over many prompts per level. Those ranges belong to that prompt on Claude Opus 5.5, and yours depend on your prompts and model.